**Team members without a company email address**

A freelancer working with a Claude Team or Enterprise organization may have only a personal address. The business email requirement applies to the person who creates the account, not to everyone else. For other members, an Owner of an organization that does not use domain capture can extend the allowed domains to public domains, for example @hotmail.com, @yahoo.com or @gmail.com.